**Loss to Follow-Up and Withdrawal in a Generated Trial Protocol**

Anthropic's anthropics/healthcare GitHub repository includes a Claude Code skill, clinical-trial-protocol, that drafts preliminary protocols for drug and medical device studies. Step 3 of the skill instructs Claude to write subsection 7.3, "Lost to Follow-Up," at a length of about 20 lines.

A participant is lost to follow-up (LTFU), in the skill's definition, when two things are true: the person fails to return for scheduled study visits, and the person cannot be contacted despite documented attempts. Missed visits alone do not meet the definition.

Withdrawal is a separate category. When a participant withdraws, that person has actively declined. Loss to follow-up is passive, because the study simply cannot reach the person. The skill adds that nobody counts as LTFU until all contact attempts have been exhausted.

Two prohibitions accompany the definition. A participant must not be considered withdrawn without documented contact attempts. LTFU participants must not be replaced, unless the protocol specifies replacement.

Once a participant is classed as LTFU, the protocol text calls for notifying the sponsor and reporting to the institutional review board (IRB) per that board's requirements. The participant also remains in the intent-to-treat (ITT) analysis. Data up to the last contact are used, and whatever is missing is handled per the statistical analysis plan.

The skill's disclaimers state that its protocols are preliminary and do not constitute official FDA or IRB determination or approval.